How can a team tell that its move to the `anthropic` Python SDK 1.x is complete? Nearly all leftover 0.x call sites are type errors once 1.x is installed, so a configured type checker exposes most of them, though not necessarily every one. The test suite is also worth running when it works without credentials. One check has to pass regardless, with `<scope>` standing for the upgraded files or directory:

```bash
python -m compileall -q <scope>
```